**Design note: repeated content in a report-reading agent**

**Situation.** The team is building an agent on Claude that answers questions about a set of reports. Every request carries the same system prompt (the agent's standing instructions) and the same reports.

**Requirement.** Repeated content should be cached. Caching a system prompt or documents that every request repeats saves time and money, and both kinds of repeated content are present in this design.

**Options.** Claude offers two ways to build, and the team considered both.

1. *Messages API.* The team writes the agent loop, meaning the cycle of requests and tool calls through which the agent does its work.
2. *Claude Managed Agents.* This product is in beta. It runs the agent loop and the tools on the developer's behalf, so the team would not write the loop.

**How Claude Managed Agents matches the requirement.** The reports can be uploaded, and Managed Agents reads files that a developer uploads. Prompt caching, the feature that caches repeated request content, is built in. Compaction, which condenses context as a conversation grows, is built in as well.

**Decision.** The team will use Claude Managed Agents. Nobody on the project needs to own the loop code, and file reading, prompt caching and compaction come with the product.

**Recorded caveat.** Claude Managed Agents is a beta product, and the team accepts that status for this project. If the team later wants to write the loop itself, the Messages API is the other way to build with Claude.